Tomasz tinkers with firmware at home. His project folder sits on his desktop computer, and the test board answers only on his home network. He wants to keep steering Claude Code from his phone while he's in the garage, and he has been trying to make a cloud session see those files.

Claude Code Remote Control is the better match. A cloud session runs in a cloud environment, with that environment's network access and setup. A Remote Control session instead connects the web and mobile interfaces to a session on your own machine, and it uses that machine's network and files, with no cloud environment involved. Tomasz runs the session on his desktop and works with it through the mobile interface, so the local folder and the home network are what Claude uses.